An RBAC Group does not necessarily have Claude Code managed settings of its own. The beta Claude Code Managed Settings API has a dedicated error for a group without any, and it is the only one of the API's five error codes to use HTTP status 404, since the other four use 400. The code is `rbac_group_managed_settings_not_found`.